**`BetaClaudeTagBundleCredential`**

`BetaClaudeTagBundleCredential` is the object that represents a Bundle credential in the Claude API's beta Claude Tag organization API. A Bundle credential is a secret that a Bundle holds for an outside service. Claude Tag adds the secret to the requests that a session sends to that service, and it does not give the secret to the session. The Get Bundle Credential endpoint returns an object of this type.